# Review Notes: A Draft MCP Interest Group Charter

These comments review a hypothetical draft charter for a new Model Context Protocol Interest Group (IG), a group type for discussion and knowledge-sharing. They apply the charter template of SEP-2149, a Final process proposal created 2025-01-15 and kept as a historical record that does not reflect later changes.

**In Scope lists "SEPs owned" and "SDK components."** Those headings belong to Working Group (WG) charters. For an IG, In Scope names the topic areas for discussion and the types of output, for example problem statements, use cases and recommendations. Please rewrite it along those two lines.

**The draft has an Authority & Decision Rights table.** A WG must define explicitly which decisions it makes at which authority level. An IG makes no binding decisions, so this charter does not need the table.

**Membership is an empty heading.** Membership should list current members with their participation levels, if any. When nobody has joined yet, the template says to leave it out.

**Deliverables & Success Metrics was copied from a WG charter.** WGs fill in an Active Work Items table, with Item, Status (Draft, Review or Approved), Target Date and Champion, and add measurable Success Criteria. IGs do not track formal deliverables. If you want readers to see what is coming, you may list current discussion topics or planned outputs such as problem statements and recommendations. Parts marked "(WG only)" are optional for IGs, so removal is fine too.

**The Changelog is missing.** The template closes with a Changelog that records each charter version with its date and what changed. Add one at the end.